**Zoom RTMS video parameters**

Video parameters for a Zoom RTMS media handshake are given in the manual WebSocket example of the partner-built Zoom plugin (anthropics/knowledge-work-plugins). `content_type` 3 means RAW_VIDEO. `codec` accepts JPG, PNG or H.264, and `resolution` runs from SD to QHD. `fps` can be anything from 1 to 30, except that JPG and PNG are capped at 5. A `data_opt` of 3 requests a single active speaker. The sample values ask for HD H.264 at 25 frames per second:

```javascript
{
  content_type: 3,     // 3=RAW_VIDEO
  codec: 7,            // 5=JPG, 6=PNG, 7=H.264
  resolution: 2,       // 1=SD, 2=HD, 3=FHD, 4=QHD
  fps: 25,             // 1-30 (JPG/PNG max 5)
  data_opt: 3          // 3=Single active speaker
}
```